Getting only the reply text out of a Claude Managed Agents session (beta) takes two checks in Python, one on the event and one on each content block. The event must have the type `agent.message`, and a block within `event.content` must have the type `text`. Matching blocks are written with `print(block.text, end="")`, and reading stops once `session.status_idle` shows up.

```python
with client.beta.sessions.events.stream(session.id) as stream:
    for event in stream:
        match event.type:
            case "agent.message":
                for block in event.content:
                    if block.type == "text":
                        print(block.text, end="")
            case "session.status_idle":
                break
```